**Q: I'm on a marketing team. My understanding is that the Orshot connector for Claude handles posting and engagement too, and isn't limited to making the creative. Have I got that right?**

Yes. The Orshot connector's listing in the Claude marketplace gives it three purposes. The first is automating videos, PDFs and images from templates for marketing. The second is posting to social platforms. The third is tracking and growing engagement. The listing's summary line reads: "Automate Videos, PDFs and Images from templates for marketing, post to social platforms, and track and grow engagement". Orshot itself is an API that renders media from templates, and the connector is how Claude works with it, from producing the content through publishing it and reading the results.